**Two ways to get a Claude Managed Agents loop exit wrong**

A loop that quits on every idle event leaves too soon, and a loop that waits only for termination overlooks idle events that should end it. Correct client code for Claude Managed Agents breaks in two situations. One is the arrival of `session.status_terminated`. The other is `session.status_idle` carrying a `stop_reason` other than `requires_action`. An idle event that does carry `requires_action` is no reason to break.